**I load a big dataset at the start of a Claude Science chat. The old app had persistent kernels, so it just stayed in memory. Will I have to reload it for every step now that Claude Science is in Claude?**

Not for every step. Claude Science in Claude keeps your data loaded between steps, which is its alternative to the persistent kernels of the closed Claude Science desktop app. The exception concerns idle chats: when code runs in the cloud, which is the default, your loaded data may be cleared when a chat is idle. If you need the dataset to stay loaded longer, use your own computer or cluster for running the code instead of the cloud.